**Changing organization-wide Slack defaults for Claude Tag**

To alter the Slack defaults for a whole organization, an administrator opens Claude Tag settings in claude.ai and uses the **Slack** page. Scripting that edit isn't an option, because it is one of the tasks kept in claude.ai. For any other Claude Tag setting, the question is whether it is one of the six that the beta Claude Tag API (Claude Enterprise only) supports; if it isn't, claude.ai is again where the change happens.